**Is polling with /loop the only way to catch CI failures in Claude Code?**

*I assumed that I have to run `/loop` every minute to notice a failed CI run. It seems clumsy. Is that the only option?*

No. `/loop` and the other session-scoped scheduled tasks in Claude Code re-run a prompt on an interval, and two neighboring features cover needs that an interval doesn't match.

If you want Claude to react to events as they happen, use Channels. With Channels, your CI can push the failure directly into the session, so nothing has to poll.

If you want the session to keep working turn after turn toward a condition, use `/goal`. It is oriented around the condition and not around a clock.

For your case of noticing failed CI runs, Channels is the matching feature.